"The response above may be incomplete" covers a server error, dropped connection or stalled stream that reaches Claude Code after Claude has completed a block of text or a tool call, or started one after finishing its thinking, but before the response is finished. Claude Code doesn't re-run the request, because that could execute the same tool calls twice. It keeps what Claude completed, runs any finished tool calls, and continues the turn from their results. Before v2.1.199, a mid-stream server error made Claude Code discard the partial output and report the whole turn as an error.